The only application security specialist at a logistics startup was reviewing a new tool that developers wanted to use. The tool, the AWS Agents for DevSecOps plugin for Claude Code, runs on two agents, and she needed to know which one touched her area and what it did there.

AWS Security Agent is the one. In this plugin it handles three things: automated code security scanning, penetration testing, and vulnerability remediation. Scanning looks for weaknesses in source code, penetration testing tries attacks against live endpoints, and remediation means fixing what was found. The plugin can apply auto-generated fixes.

Release review, release testing, incident response, topology exploration and telemetry queries belong to the second agent, AWS Ops Agent. Developers reach the security functions with prompts such as "Run a pentest against my staging endpoint", after installing the plugin and configuring AWS credentials.